**Managed settings and organization-wide WebFetch rules**

Managed settings are where a Claude Code `WebFetch` permission rule goes when it should apply to an entire organization. An organization can also set `allowManagedPermissionRulesOnly`. With that key set, Claude Code ignores any rule in a user's own settings file for `WebFetch` calls, so a personal entry like `WebFetch(domain:example.com)` has no effect. The rule has to be added to managed settings by an administrator.